**Address, hash and byte count for each file of an MCP-served skill**

Whenever a Model Context Protocol server enumerates the files of an Agent Skill (a folder containing `SKILL.md` and supporting material), it reports where each file can be read, a SHA-256 hash of it, and how many bytes its raw content occupies. All three values are mandatory under the Skills Extension proposal SEP-2640 of 2026-04-23, now a Final historical record. A file of 18433 bytes appears as follows, with its hash abbreviated after the `sha256:` prefix:

```json
{
  "uri": "skill://pdf-processing/references/FORMS.md",
  "digest": "sha256:e6f7a8b9...",
  "size": 18433
}
```

The fields are `uri`, `digest` and `size`, found in the `resources` array of a `skills/list` entry.